**Options of a Claude Agent SDK hook matcher**

A hook matcher (`HookMatcher` in Python, a plain object in TypeScript) takes four options. `hooks` is required: a `HookCallback[]` array of the callback functions to execute when the pattern matches. The other three are optional: `matcher` holds the pattern, `timeout` is a number of seconds, and `onFailure` (`on_failure` in Python) sets what a failed callback does. Leaving `timeout` out makes Claude Code apply the event's default timeout, and SDK callbacks follow the defaults for `command` hooks.

```typescript
hooks: {
  PreToolUse: [{ matcher: "Bash", hooks: [myCallback], timeout: 30 }]
}
```

`myCallback` is your own function.